The finance team at a shipbuilder keeps a spreadsheet where employees paste claude.ai chat links next to a contract number, and a developer has been asked to retire it. Chat tags in Claude Enterprise cover this need. Users can set a tag, such as a cost code, on a chat, and the Claude Compliance API returns it without any side spreadsheet.

Both List chats and Get chat messages include a `tags` object that maps each tag's key to its current value:

```json
"tags": {
  "cost_code": "CC-4410"
}
```

Two conditions apply. The organization must be a Claude Enterprise organization that is eligible for tags, and the chat must be outside any project, because users cannot tag a chat that sits in one. The developer's requests use a Compliance Access Key with the `read:compliance_user_data` scope.